Outbound traffic at a furniture factory's office passes through an intermediary server, and the network team opens nothing without a written request. A developer who wants Claude to read production schedules has been guessing at firewall entries one ticket at a time.

A single request can replace the guessing, because MCP tunnels in Claude Enterprise have defined network requirements in three areas: hostnames, ports, and forward proxy settings. The intermediary server is a forward proxy, so all three areas concern this office. The developer takes the values from Network requirements and sends them to the network team together.

One related check sits on the Claude side. The organization's IP allowlist applies to connect tokens, so an install that uses a connect token needs an entry. The allowlist doesn't limit where a research preview tunnel's token works.